Issuer URL and JWKS source are the two settings on a federation issuer (`fdis_...`), which registers an OIDC identity provider for Workload Identity Federation with the Claude API. The issuer URL must be the exact `iss` claim value in the provider's JWTs: `https://token.actions.githubusercontent.com` for GitHub Actions, or something like `https://oidc.eks.us-west-2.amazonaws.com/id/EXAMPLE` for an EKS cluster. The JWKS source tells Anthropic how to get the public keys that verify signatures. You typically register one issuer per environment.